Since learning is the goal, one Claude legal plugin deliberately withholds the answer and drills the student Socratically instead. Students can use it to brief cases, build outlines, have work graded on the IRAC structure (issue, rule, application, conclusion), and prepare for the bar with distinctions drawn between jurisdictions. Anthropic's legal industry guide for Claude calls this plugin Law Student.